A developer who wants Claude to work with tools from a Go program cannot turn to the Agent SDK, because no Go version of it exists yet. What Go does have is the Anthropic Go SDK, which calls the Claude API and offers tool use as a beta feature. The name to look for when building that tool use is `BetaToolRunner`.